**An immediate exit while adding a claude.ai connector**

Suppose you ask Claude to add a connector in Claude Code, pipe the command's input or output, or work in a cloud session. You get a link and instructions on what to click, and the command exits; complete those steps on claude.ai and load the tools afterward. The messages `already connected` and `needs no sign-in from you` also end things early, with no browser and nothing left except loading tools through `/reload-plugins` or a new session. Neither outcome is an error from `claude mcp add --web` (v2.1.330+ on Pro, Max, Ultra; v2.1.332+ on Team, Enterprise).